**`content[0]` in a Claude API response that includes thinking**

`content[0]`, the first content block of a Claude API response, is a `thinking` block whenever the response includes thinking. A `thinking` block has no `text` field, so code that reads the answer from the first position fails. Select blocks by their `type` and take the answer from the `text` blocks. In Python, with `response` holding the parsed JSON body:

```python
answer = "".join(
    block["text"]
    for block in response["content"]
    if block["type"] == "text"
)
```